Two employees who ask a help desk bot the same question should get answers drawn from the same material. A matching layout alone does not address that need, because the thing that must stay steady is the context behind the answer. For work of this kind, including chatbots and knowledge bases, the approach is to give Claude a fixed set of information and ground its responses in that set. Anthropic calls this using retrieval for contextual consistency.